# Handoff Checklist: Accepting Managed Agents Setup from a Coding Assistant

A coding assistant has drafted the setup for a Claude Managed Agents project and is waiting for approval. Managed Agents definitions live in files, and the `ant` CLI command `ant apply` syncs them. Go through these items before and after saying yes.

**Before approval**

- [ ] `ant --version` reports 2.18.0 or later. If the assistant used the SDK instead, that was your choice or installation was impossible, and the script is a run-once file calling `environments.create()` followed by `agents.create()`, with the IDs saved.
- [ ] Authentication matches the platform. On Claude Platform on AWS, `AWS_REGION` and `ANTHROPIC_AWS_WORKSPACE_ID` take the place of `ant auth login`. Claude Models on Google Cloud (Anthropic managed) needs the latest `ant` and its platform-specific setup.
- [ ] `agents/<name>.md` has the system prompt as its Markdown body, with `name`, `model`, `tools`, `mcp_servers` and `skills` in YAML frontmatter. A new sandbox is described separately in `environments/<name>.yaml`.
- [ ] You have read the dry-run plan, and it touches only files the assistant wrote.

**The approval**

The assistant's shell has no terminal, so `ant apply` there prints the plan and quits without applying. Only `--yes` makes it proceed, and that flag is your decision. The assistant adds it after you agree, and never adds `--force` or `--prune` unprompted.

**After the apply**

- [ ] `claude-lock.json` sits next to the definitions and is committed with them. Without it, a later `ant apply` creates duplicates.
- [ ] Agent and environment IDs, plus the deployment ID for a scheduled agent, were copied once into config or env vars from entries such as `resources["./agents/<name>.md"].id`, where the key is the path the plan printed.
- [ ] Application code never opens the lockfile.